**What a trade study is, and which part of it the trade-study-report skill takes on**

When an engineering team has several candidate designs and must commit to one, the formal method is a trade study. It has five parts: the criteria that matter, weights that say how much each one matters, a score for each option against each criterion, a weighted total that ranks the options, and a memo that defends the pick when it comes up for review.

The trade-study-report skill works on this kind of study. It is one of the skills in the Claude for Manufacturing plugin, published in the anthropics/claude-plugins-official repository on GitHub. Given a filled-in trade study matrix and its analysis results, it produces a scored comparison and a decision memo, and every score is cited to its source.

Its premise is stated in one line: "The analysis is the expert work; the memo is assembly." In the skill's account, an engineer runs the simulations and then loses a day or more turning the results into a document. That time goes to assembling scores, writing up the reasoning, formatting a table, and defending the result the first time someone asks "what if cost mattered more?" The skill does the assembly.

The engineering analysis stays outside its scope. The skill does not run it, and reads only scores that already exist. These can come from the variant manifest that the plugin's `design-space-explore` skill outputs, from a simulation report, or from engineering judgment, provided that the judgment is stated plainly as judgment. From those scores it builds a ranked, defensible comparison.